Replies came back when the team behind a greenhouse-scheduling agent pinged one sandbox pod from another. Their network policies evidently aren't stopping pings, which leaves sandbox code a way to send data out.

With self-hosted Claude Managed Agents on Kubernetes, the fix goes on the nodes. Run both commands on every node that hosts sandboxes, and set the node to run them at each boot:

```bash
iptables -w -t mangle -I PREROUTING 1 -i veth+ -p icmp --icmp-type echo-request -j DROP
ip6tables -w -t mangle -I PREROUTING 1 -i veth+ -p ipv6-icmp --icmpv6-type echo-request -j DROP
```

The interface name needs adapting first. `ip link` shows the prefix of the pods' interfaces, and that prefix replaces `veth`. When those interfaces have a `master`, such as `cni0` on k3s, write the master's name in place of `veth+`. Afterward, repeat the ping between the two sandbox pods and confirm that it reports `100% packet loss`.